**Q: My assumption is that once KPMG adopts the automated review in Enterprise Frontier Safeguards, it replaces the firm's own risk controls. Correct?**

No, KPMG describes it as an addition. Automated misuse review is the part of Anthropic's Enterprise Frontier Safeguards that flags signs of serious AI misuse. Todd Lohr, KPMG US Vice Chair and Head of Client Technology & Innovation, said in a November 23, 2026 interview that KPMG sees it as a natural extension of Trusted AI, the firm's own AI framework, and an enhancement to its existing risk management processes. His argument was that four elements combined, namely automated monitoring, KPMG human oversight, governance controls, and independent assurance, create a stronger and more resilient framework than any one approach alone.